Two colleagues share a tutoring agent built on the Claude Agent SDK for Python and want opposite things. Amara resumes long sessions and wants prompt caching to hold up across them. Ben is still rewording the extra instructions appended to the system prompt and wants each edit picked up.

A single field serves both. Version 0.2.153 added `snapshot` to `SystemPromptPreset` and introduced a new `SystemPromptCustom` typed dict. When `snapshot` is True, the session keeps the system prompt recorded on its first request, which improves prompt-caching behavior across resumed sessions; that is Amara's setting. When `snapshot` is False, the prompt is rebuilt on every request, which is useful while iterating on `append` text; Ben uses that while he edits. The feature requires CLI 2.1.257 or later, so both need a CLI at least that recent in addition to SDK 0.2.153 or later.